"Share" in Claude 3D Builds shares a design the same way as any other artifact. People who have view-only access or a public link can't export the design directly. If they have 3D Builds themselves, however, they may be able to duplicate the design and then change or export their own copy. The feature is in beta on Pro, Max, and Ultra plans.